Uploading fresh copies of the files changes nothing for members when a plugin is pinned and its skills were never fully registered with claude.ai. Selecting the currently served version once more has no effect on registration either. What repairs it in the Claude Plugins API is the combination, in order: store the files as a new version, then switch the plugin to that version by updating `served_version_id`.